# Worked Example: Counting Round Trips for an MCP-Served Skill

Suppose a Model Context Protocol (MCP) server publishes an Agent Skill, a directory of workflow instructions for an agent, using the Skills Extension defined in SEP-2640 (created 2026-04-23, status Final). The skill holds a `SKILL.md` and twenty supporting files, 21 files in total.

**How the files are served.** SEP-2640 builds on MCP's existing Resources primitive, so each of the 21 files is a separate resource, conventionally addressed with a `skill://` URI. The SEP lists SEP-2076, which makes Agent Skills a first-class primitive, as the alternative approach.

**What three sessions cost.** Each file takes one `resources/read` round trip, and the host retrieves a file only when it is needed. Assuming nothing is cached yet:

| Session | Files used | File reads |
| - | - | - |
| A | `SKILL.md` only | 1 |
| B | `SKILL.md` and two supporting files | 3 |
| C | All files | 21 |

Adding another twenty files that session B never touches would leave its count at 3. The cost tracks usage within the session, whatever the skill's overall size.

**What an archive would have changed.** Archive distribution, a feature of an earlier revision that was removed during review, would have delivered session C's 21 files in a single `resources/read`. It could also have preserved UNIX file metadata, namely executable bits and symlinks.

**What is lost.** If one supporting file is a script marked executable on the server, or a symlink, the final extension has no way to represent that property, because individually served resources cannot carry it.